The GA4 Skills plugin, made by Surendran B for the Claude marketplace, names seven areas that its Google Analytics 4 skills cover. According to its listing, these are accurate anomaly triage, matched period comparisons, UTM attribution, AI referrals, bot filtering, ecommerce, and experiment impact. The 11 skills in the plugin are meant for AI agents.